**Per-class measurement in preserved-thinking work**

Traffic classes are treated as separate harnesses during a preserved-thinking migration, which removes the history edits that invalidate `thinking` blocks on Claude models such as Claude Opus 5.5. Sharing a Claude API key does not merge them. An interactive chat path is one class and a background agent loop is another. The break profile (the account of which conversations break), the fixes and each validation are all run once per class.